A grant writer at a community theater stores drafts in Google Drive and older budgets in folders on her laptop. The theater's ticketing service has an API but no native Claude support. She wonders how Claude could work with all three.

Each case calls for Model Context Protocol (MCP), which gives Claude standardized access to external systems through MCP servers. In "Extending Claude's capabilities with skills and MCP servers," published December 19, 2025, Anthropic recommends MCP servers for file operations, meaning reading from and writing to Google Drive and accessing local filesystems. It also recommends them for API integrations, described as "connecting to services that don't have native Claude support."

Her drafts and laptop folders fall under file operations, and the ticketing service falls under API integrations. All three are matters of Claude accessing something, which is the job Anthropic assigns to MCP.